The `seen` set is the dedupe record in this Python generator, which merges a Claude Managed Agents session's history with its live stream:

```python
def connect_with_consolidation(client, session_id):
    stream = client.beta.sessions.events.stream(session_id=session_id)
    history = client.beta.sessions.events.list(session_id=session_id)
    seen = set()
    for ev in history:
        if not ev.processed_at:
            continue
        seen.add(ev.id)
        yield ev
    for ev in stream:
        if ev.id not in seen:
            seen.add(ev.id)
            yield ev
```

History events are yielded first and their IDs stored, except queued ones lacking `processed_at`, which are left for the stream to deliver. The second loop yields only stream events whose IDs have not been stored.